The invention-intake skill in the ip-legal plugin of Anthropic's claude-for-legal repository checks an invention disclosure through a series of screens, beginning with novelty signals and obviousness flags. Claude is instructed to walk the screens in order and give each one its own verdict. The three possible verdicts are `✓ clear`, `🟡 flagged — needs further look`, and `🔴 red flag`. The skill asks for the reasoning behind each verdict to be explained briefly and without padding.